**Q: We built a plugin marketplace locally and haven't connected it anywhere yet. Is there a way to find out whether claude.ai would accept it before we do?**

Yes. The Claude Plugins API, open to Claude Enterprise organizations only, has a dry-run check named Validate Plugin Marketplace Archive. Zip up the marketplace directory and send it to `POST /v1/organizations/plugin_marketplaces/validate_archive`. The reply tells you whether that marketplace would synchronize into claude.ai. The call does not connect the marketplace and does not store it.

```bash
curl https://api.anthropic.com/v1/organizations/plugin_marketplaces/validate_archive \
    -H 'Content-Type: multipart/form-data' \
    -H 'anthropic-version: 2026-10-21' \
    -H "Authorization: Bearer $ANTHROPIC_API_KEY" \
    -F 'archive=@/path/to/archive'
```

The key has to be an Admin API key carrying the `read:plugins` or `write:plugins` scope.